A build engineer has written and registered a new house-style check for the Anthropic SDK for Java. Next he must switch it on for the project, and he also wants to set exclusions for it.

Both happen in one file. In the anthropics/anthropic-sdk-java repository, a new rule from `anthropic-java-detekt-rules`, the module holding the SDK's custom detekt rules, is enabled in `config/detekt/detekt.yml` under the `anthropic:` key, along with any `excludes` it needs. This file is different from `src/main/resources/config/config.yml`, where the rule gets its default `active: true` entry in the previous step; adding a rule involves both. Enabling it in `detekt.yml` is the fourth of five steps. What remains is a test in `AnthropicRulesTest.kt`, then running `./scripts/detekt-baseline` and committing the updated baselines.